An on-call engineer at a bike-sharing company sees the words `invalid address` beside her trace export. She checks the hostname, finds it spelled correctly, and is puzzled.

That text comes from `last_error`, a field of `delivery_health.traces` in the `anthropic_beta_telemetry_destination` data source of the public-beta Anthropic Terraform provider. It describes the most recent failed delivery to an OpenTelemetry destination. The message `invalid address` covers two cases: a hostname that doesn't exist, and an address that isn't publicly routable. A correctly spelled hostname can still fall into the second case, so she checks both.

Other example messages are `temporary DNS failure`, `TLS failure`, `timeout`, `connection failure`, `HTTP error (status 503)` and `redirect (status 301)`. The provider's reference points to the OpenTelemetry export guide for the likely cause of each error.